You chose to remove a worktree as you left an interactive Claude Code session, yet its directory and branch still exist. That outcome is expected when Claude Code detects a second session working in the same git worktree, the separate checkout Claude created. Your removal choice is overridden, and nothing is deleted. Claude Code prints a message in that situation for you to follow, and you can recognize it by the words `Worktree kept at`.